A team that ships both Java and TypeScript services on the Claude API has two rules to apply when recording the move from MIT to Apache 2.0 that accompanies the SDK versions for API version `2026-10-21`. On the Java side, the relicensing includes all `com.anthropic` artifacts. On the TypeScript side, each platform package switches when it reaches its own 1.0.0: `@anthropic-ai/google-cloud-sdk`, `@anthropic-ai/aws-sdk`, `@anthropic-ai/foundry-sdk`, `@anthropic-ai/vertex-sdk`, and `@anthropic-ai/bedrock-sdk`. Neither rule requires editing code.